**Test plan for a desktop driver**

This plan covers a driver, the class that operates the desktop, written for the beta computer toolset in Anthropic's Python or TypeScript SDK. The SDK can't be relied on to check a call's input, and it places no limit on `duration`, `repeat`, or `scroll_amount`, so validation belongs in the driver and in these tests.

**Group A: bad input.** Each case passes when the driver raises `ToolError` (throws it in TypeScript) and leaves the desktop untouched. A driver that nudges the value into range fails the test.

1. A point outside the screenshot.
2. A `wait` lasting several minutes.
3. A very large `repeat`.
4. A very large `scroll_amount`.

The check for case 1 in Python, with 1280x720 screenshots:

```python
from anthropic.tools import ToolError

def check_point(coordinate: list[int]) -> None:
    x, y = coordinate
    if not (0 <= x < 1280 and 0 <= y < 720):
        raise ToolError(f"[{x}, {y}] is outside the 1280x720 screenshot")
```

Review the message text as well, since Claude reads it and can follow up with a corrected call.

**Group B: return values.**

| Call | Driver returns | Expected for Claude |
| --- | --- | --- |
| `screenshot` or `zoom` | `BetaScreenshotResult` | A single image block |
| `cursor_position` | `BetaComputerCursorPositionResult` | Text shaped `X={x},Y={y}` |
| `left_click` | Nothing | `Clicked.` |
| Any other tool, with text | One line | A short confirmation, then the line as its own text block |

**Group C: refusal.** Make the `confirm` approval callable return false for `type`. Expect an error result, a run that carries on, and this text: `The user did not grant permission to run 'type'. Do not retry it unless the user asks you to.`